**Q: How can I tell whether our profile is really controlling Claude Desktop on a given device? It's installed, so I assumed that settles it.**

Having a profile installed doesn't prove that it manages the configuration. On the device in question, open the in-app configuration window at **Developer > Configure Third-Party Inference…**. If it opens read-only, the profile manages the device's Claude Desktop configuration. If you can still edit the window, the profile doesn't manage it, for example because it sets only app-behavior keys.

Remember that a profile takes effect at the app's next launch. The result matters because Claude Desktop doesn't offer or accept the Claude API account sign-in on a device whose configuration a profile manages.